**Q: I've filled in the `MCPClient` class from the Claude Academy course "Introduction to Model Context Protocol". How do I create one and tell it which server to use?**

Use it as an async context manager, and give it a `command` and `args` for the server:

```python
async with MCPClient(
    command="uv", args=["run", "mcp_server.py"]
) as client:
    result = await client.list_tools()
    print(result)
```

The `command` is `"uv"` and the `args` list is `["run", "mcp_server.py"]`, which together identify the course's Model Context Protocol (MCP) server. Inside the block, `client` is ready for calls such as `list_tools()`, which fetches the server's tools. `MCPClient` is the custom Python class written in the course, a wrapper around the MCP Python SDK's session that handles connection cleanup automatically.